**Counting Cowork cloud activity per user**

Suppose a Team or Enterprise administrator wants a per-user breakdown of OpenTelemetry events from Cowork sessions that run in the cloud. Grouping by `user.email` can drop events, since the email may be missing, as can happen when a scheduled task runs in the cloud. Grouping by `user.id` can split one person into several, since that value may change partway through a cloud session. The attribute that suits the job is `user.account_uuid`, the account's UUID, which first-party deployments include.